# Reading web tool failure signals in Claude Managed Agents

Web access problems in Claude Managed Agents (beta, header `managed-agents-2026-04-01`) show up in different places. This reference separates three situations involving `web_search` and `web_fetch`.

| What you observe | Meaning | Response |
| --- | --- | --- |
| `url_not_allowed` on every call by one agent, with text including `no domain is permitted` | The combined `allowed_domains` lists share no domain | Fit the listed agent's list inside the session agent's list |
| A `session.error` event, then `idle` | A previously accepted setting is now invalid | Fix the session's tools and the agent, then send a message |
| No web calls from the grader | Expected behavior | None |

## Every call is refused

This case arises in multiagent sessions, where an agent in the `predefined_agents` list of `subagents` is subject to other agents' lists too. Suppose the session's agent allows only `example.com` and a listed agent allows only `example.org`. The tool is not removed from the listed agent, but none of its calls succeed. The tool description also informs the model that no domain is permitted.

## The session stops and goes idle

When a session first initializes a web tool, it validates the configuration again. If something that passed earlier no longer passes, the session reports `session.error` and returns to `idle` with no retry. To resume, update the session's tools with the corrected setting, update the agent so that later sessions start correctly, and send a new `user.message`.

## The grader never searches or fetches

An outcome-driven session includes a grader, and that grader runs without either web tool whatever the settings say.